At 2 a.m., the nightly job that writes basketball recaps for a sports site died on every game. Someone had pointed it at Claude Opus 5.6 the afternoon before, and the log repeated this 400 error:

```text
"thinking.type.enabled" is not supported for this model. Use "thinking.type.adaptive" and "output_config.effort" to control thinking behavior.
```

The message means the request set a thinking budget, a token count sent as `thinking: {"type": "enabled", "budget_tokens": N}`. Code written for Claude Opus 4.6, 4.5 or 4.1 may contain it, and Claude Opus 5.6 rejects it.

Search the job for `budget_tokens` and remove it. In the Python SDK, change the arguments to these:

```python
thinking={"type": "adaptive"},
output_config={"effort": "medium"},
```

The effort level now governs how much the model thinks. Try other levels on sample recaps before choosing one.